The maker of a recipe-planning app runs long agent tasks that draft weekly menus. After a month of testing, he assumes the old test conversations have vanished by themselves, the way a throwaway script's output does.

With Claude Managed Agents (beta), they have not. A session, meaning a running agent instance that performs a task, is a stateful resource, and its transcript persists until you delete it. If he wants the test transcripts gone, he has to delete them; waiting will not clear them.

The retention status points the same way. Managed Agents is not eligible for zero data retention (ZDR). There is one exception: self-hosted Managed Agents under Legacy ZDR. Outside that exception, he should plan on the feature being ineligible for ZDR and make transcript deletion an explicit step in his cleanup routine.